Screenshots and a rough timestamp are what the developer of a pet-adoption matching site plans to send Anthropic about one puzzling Claude API call. There is a more precise way to point at that call.

Each API response includes a unique `request-id` header, with a value such as `req_018EeWyXxfu5pfWkrYcMdjWG`. If the call returned an error, the same identifier sits in the `request_id` field of the error response body. Including this ID when contacting support about a specific request helps resolve the issue quickly.

On Claude Platform on AWS, responses carry two IDs: the AWS request ID in `x-amzn-requestid`, which is primary, and the Anthropic ID in `request-id`, which is secondary. The secondary one is still the ID for Anthropic support tickets, while the AWS one serves CloudTrail lookups.